**Q: I figured `GET /clips/{clipId}` is how you download a Zoom clip. Is that the download call?**

No, downloading has its own endpoint. In the Zoom Clips API, `GET /clips/{clipId}` is summarized as "Get a clip" (operation ID `GetClipById`), while the download call adds `/download` to the path:

```http
GET /clips/{clipId}/download
```

Its summary is "Download a clip" and its operation ID is `downloadClip`, written with a lowercase first letter. `{clipId}` is the ID of the clip to download. The Clips reference in the partner-built Zoom plugin for Claude lists this endpoint as the only operation under the Download tag, one of the seven tags that group the Zoom Clips API's 13 operations.